**Q: I'm about to `scp` things from our first tunnel host to a new one (Claude Enterprise MCP tunnel, Docker Compose). What goes over, and what cleanup follows?**

Copy four items from the first host into the added host's deployment directory:

- `docker-compose.yaml`
- `config/`
- `data/tls.crt`
- `data/tls.key`

Once they arrive, give both TLS files owner `65532` and mode `0600`. Then delete any transfer copy, such as a file you staged in a home directory along the way.

The connect token isn't on the list. The added host gets one named for it from an Owner or Primary Owner, stored in `data/connect-token`. You also write its `.env` yourself, using the values from the first host's file.